**Code walkthrough: the entity scorer in the Claude Cookbook knowledge graph guide (Python)**

The Claude Cookbook guide "Knowledge graph construction with Claude" (published March 23, 2026) checks extracted entities against hand-labeled answers. Its scoring cell starts by locating two data files.

```python
data_dir = Path("data")
if not data_dir.exists():
    data_dir = Path("capabilities/knowledge_graph/data")
with open(data_dir / "sample_triples.json", encoding="utf-8") as f:
    gold = json.load(f)
with open(data_dir / "alias_map.json", encoding="utf-8") as f:
    ALIASES = json.load(f)
```

The first path works when the kernel runs from the notebook's own directory, and the second covers a launch from the repo root. `gold` holds the hand-labeled set, and `ALIASES` maps variant spellings to gold names.

```python
def norm(name: str) -> str:
    lower = name.lower().strip()
    return ALIASES.get(lower, lower)

def prf(predicted: set, gold: set) -> tuple[float, float, float]:
    tp = len(predicted & gold)
    p = tp / len(predicted) if predicted else 0.0
    r = tp / len(gold) if gold else 0.0
    f1 = 2 * p * r / (p + r) if (p + r) else 0.0
    return p, r, f1
```

`norm` lowercases and trims a name before the alias lookup, and an unlisted name passes through in lowercase. In `prf`, true positives are a set intersection, and each division returns 0.0 when its denominator is empty or zero.

Each gold document is then scored twice. `raw_entities` is the extractor's output, `alias_to_canonical` is the mapping produced by entity resolution, and `gold_names` is the document's normalized gold set.

```python
raw = {norm(e["name"]) for e in raw_entities if e["source_doc"] == doc_title}
resolved = {
    norm(alias_to_canonical.get(e["name"], e["name"]))
    for e in raw_entities
    if e["source_doc"] == doc_title
}
missed = gold_names - resolved
```

A name with no canonical entry keeps its original form. The cell prints `missed`, the gold entities that remain unmatched after resolution. It scores entities only, not relations.